**Getting `linked_organization_spend_limit_reached`. Can I look up which limit the customer hit?**

You can't. This error belongs to Linked billing, the Claude API beta for billing your app's requests to a customer's Claude organization, and it has three possible causes:

* The spend cap that the customer has for your app, which limits what you can bill them each month
* The organization's **Monthly spend limit**, which covers all of its usage
* A lack of credit that can pay

The error doesn't identify which cause applies. Your app also has no view of the customer's cap or how much of it they've used. Ask the customer to check all three: the cap for your app, the organization's limit, and their credit.